Zero is where a Recharts y domain starts by default, which is a problem for negative or log-scaled data. The claude-tag-data-viz graphing skill, which uses Recharts for interactive HTML charts, warns about this. Its example component declares `var e = React.createElement` and `var R = window.Recharts`, then builds a bare axis:

```js
e(R.YAxis, null)
```

For those two kinds of data, Claude should instead pass the YAxis an explicit `domain`.